Mei runs developer tooling at a university lab. The lab has several catalogs of add-ons, and she wants a Rust command that prints them all, shows one in detail and applies a change to it.

Plugin marketplaces are the matching resource in the Anthropic Rust SDK, reached through the beta path `client.beta().organization().plugin_marketplaces()`. For the overview, `list(PluginMarketplaceListParams)` sends `GET /v1/organizations/plugin_marketplaces` and returns `Page<BetaPluginMarketplace>`. For a single marketplace, `retrieve(PluginMarketplaceRetrieveParams)` sends `GET /v1/organizations/plugin_marketplaces/{marketplace_id}`. For the change, `update(PluginMarketplaceUpdateParams)` sends a `POST` to that same path. Awaiting `retrieve` or `update` returns a `BetaPluginMarketplace`, so her command can print both results with the same code.

```rust
// params: PluginMarketplaceUpdateParams
// returns BetaPluginMarketplace
client.beta().organization().plugin_marketplaces().update(params).await
```